Camille has pasted a deeply nested JSON fragment into her Claude Code prompt and suspects a brace is unbalanced. She has been counting openers and closers with a finger on the screen.

In Claude Code's vim editor mode, enabled through `/config` → Editor mode, the `%` key does the pairing. From NORMAL mode, reached with `Esc`, pressing `%` jumps to the matching `()`, `[]` or `{}` bracket. The cursor doesn't have to sit on a bracket: when it isn't on one, `%` starts from the next bracket on the current line and jumps to that bracket's partner. Camille places the cursor on an opening `{`, presses `%`, and sees which `}` closes it.

This motion requires Claude Code v2.1.301 or later, so on an older version she needs to update first.